A main agent can repeat to a user whatever example id it finds in a tool definition. To show what an identifier looks like without that risk, either spell out its format or pick a value that could not exist. Anthropic's single-agent-loop-kit sets this as a rule in step 4 of its skill, "Keep a subagent, called as a tool": when a handoff to a subagent is replaced with a tool, real ids stay out of both the description and the schema as examples.